The Nansen plugin for Claude lists "Follow the flows" as one of its uses. Under that heading, it can show who bought or sold a given token recently. It can also show how four groups are moving that token: Smart Money, whales, exchanges and fresh wallets. The answers draw on Nansen's live onchain data.